After asking for an MCP (Model Context Protocol) task to stop with `notifications/cancelled`, the sender gets nothing back that proves the message arrived, because notifications carry no receipt. The recommended way to learn the outcome is to go on checking the task's status until it reads `cancelled`, and the request for that is `tasks/get`. When a reasonable amount of time passes with no such change, the sender is allowed to conclude that the cancellation went unprocessed. SEP-1686, created 2025-10-20 and preserved as history of the `2025-11-25` specification's experimental tasks feature, gives this guidance.